**Claude Sonnet 5.5's 86% caching saving, explained**

Claude Sonnet 5.5 saved 86% through prompt caching on Anthropic's 20-issue triage job, ranging from 86% to 87% across three sessions priced at list rates as of October 12, 2026. Claude Sonnet 5 had saved 83% on that job. The increase comes from a lower cache-read price, the rate charged for input tokens read from the prompt cache. When Anthropic priced the Claude Sonnet 5.5 sessions at the model's launch cache-read price of $0.20 USD per million tokens, the saving was 82%.